An MCP client may have several requests in flight, for instance a tool list and a second tool call, while its first tool call waits on user input. Under Model Context Protocol proposal SEP-2322 (Multi Round-Trip Requests, created 2026-02-03), none of that parallel traffic uses what the server returned with the incomplete call. The server's input requests and its opaque state string matter for one message only, the next retry of that same original request. The fields scoped this way are `inputRequests` and `requestState`.